The Inference hooks circuit breaker suspends inspection when calls to an organization's Inference hooks endpoint cross a failure threshold. While it is tripped, the organization's failure handling setting decides what happens to requests. Under fail open they are allowed through uninspected, and under fail closed they are rejected. During this period, the Claude Compliance API activity feed (`GET /v1/compliance/activities`) records no per-request Inference hooks activities.